A role-change job at a media company fails, and the on-call engineer, Rafael, sees only "403" in the alert. The job's error handler records the status and throws the response body away, so he has little to go on.

The job calls the Claude API's Update Service Account Workspace Member endpoint, part of the beta organization API, which changes a service account's role in a workspace. This endpoint has one specific error code, `sandbox_egress_restricted`, and it comes with HTTP status 403. The code appears in the response body as the value of `error.details.error_code`, so the status alone does not reveal it. The endpoint can also return the general HTTP errors that any Claude API method can return. Rafael changes the handler to log `error.details.error_code` next to the status, which lets him check whether a 403 is `sandbox_egress_restricted`.